Samir changes how hard Claude Code reasons depending on the task, then forgets what he picked. He wants the setting visible at all times.

The Claude Code status line, a bottom bar that prints a script's output from session JSON on stdin, exposes `effort.level`: `low`, `medium`, `high`, `xhigh` or `max`. This is the reasoning effort set for the session, not a level that a skill, a subagent or `ultrathink` set. If Samir picks a level the model doesn't support, the field shows the level Claude Code ran instead. A level he changes appears even before it starts. When `CLAUDE_CODE_EFFORT_LEVEL` holds a level, the field shows that level. The field is absent when the current model does not support the effort parameter.

```bash
#!/bin/bash
jq -r '"effort: " + (.effort.level // "n/a")'
```